Structure, interactivity and live context in one place were what changed how one Jamf team thought about what it could build with Claude. Three elements supplied them together: a skill's visible checklist following a multi-step process, an ask-question feature that stops to collect real input, and MCP integrations that appear almost like a heads-up display. Nick Benyo, a Software Engineer on Jamf's Enterprise AI and Automation team, cited this combination when he told Anthropic that Claude Cowork came to feel like a lightweight app framework instead of a chatbot.